**TestDino MCP server: manual testing, releases and sessions**

The TestDino MCP server handles manual testing work in addition to automated run data. Through it, an AI agent can create and update manual test cases, suites and runs, including the result recorded for each case. It can list, inspect, create and update releases or milestones. It can also create exploratory testing sessions and track them.